**Previewing a change before it lands**

A developer on a language-tutoring product has edited the files that define a Claude Managed Agents agent and environment. He wants to see every value that would be sent, with no chance of altering what is live.

The `ant apply` command in Anthropic's `ant` CLI (2.18.0 or later) creates or updates resources from such files, and it has a preview mode:

```sh
ant apply --dry-run -v agents/summarizer.md environments/cloud.yaml
```

That prints the plan with every field and changes nothing. Once he is satisfied, he drops the two flags:

```sh
ant apply agents/summarizer.md environments/cloud.yaml
```

This form prints the plan and then asks (y)es / (n)o / (d)etails. The prompt needs a terminal. Without one, `ant apply` prints the plan and exits, and it applies only when given `--yes`.